**Moving off `/v1/organizations/tunnels`**

An integration that still calls the Admin API endpoints at `/v1/organizations/tunnels` can keep doing so during a migration window, but those endpoints have been superseded in the Claude API. Their successor is the Tunnels API for MCP tunnels, which includes `POST /v1/tunnels/{tunnel_id}/archive`. Teams that migrate must send `anthropic-beta: mcp-tunnels-2026-06-22`, and they are moving to a research preview that can change with no deprecation period.